The video service path is where an iOS app using the Zoom Contact Center SDK has to keep its handling of rejoin URLs attached. That connection must be maintained when building the rejoin flow, and it is treated as a hard guardrail, one of four such rules for the iOS SDK. The requirement comes from the partner-built Zoom plugin in Anthropic's `anthropics/knowledge-work-plugins` repository, in the skill named `contact-center/ios`.